**Q: Newbie here. I set `platform = "google_cloud"` in my Anthropic provider block, but the example has no key or token in it. How is Terraform supposed to log in?**

Through Google Cloud's Application Default Credentials. When the Anthropic Terraform provider targets Claude Models on Google Cloud (Anthropic managed), that is how it authenticates, so the block only has to say where to work: `platform`, `google_cloud_project` and `workspace_id`.

Having credentials available is half of the setup. The account behind them also needs an IAM role on the Google Cloud project that you named in `google_cloud_project`. If your configuration includes resources that act on the whole organization, such as `anthropic_workspace` or `anthropic_external_key`, the role required is `roles/claude.admin`.